**Q: One of our analysts is leaving at the end of the month. She used Claude in the browser a lot before we switched to the desktop app. Can we sort out her old conversations after she's gone, or is there something she has to do first?**

Have her run the Claude for Government Web import before her last day. That import copies a user's conversations and projects from Claude for Government Web, the retired browser app, and only the user can run it for their own data, after signing in with their work account. An administrator can't export her conversations for her. The same advice applies to anyone departing: get the import done while the person is still at the agency. Her Claude Desktop app needs to be up to date before she starts.